As a server tool, web fetch is executed by the Claude API: the content is retrieved during the request and placed into the conversation, with nothing for the developer to run and no `tool_result` to return. Timing changes in one case. If Claude calls web fetch and one of your client tools in the same group of parallel tool calls, the response arrives with `stop_reason: "tool_use"` before the fetch has run. The API performs the fetch after you send back the client `tool_result` blocks.